**Simple ticket-tagging job on Claude Opus 5.6. No budget allowed, no off switch. What knob is left for how hard it thinks?**

Use `output_config.effort`. Claude Opus 5.6, Claude Sonnet 5.6 and Claude Opus 5.5 always think, and they answer both a thinking budget (`budget_tokens`) and `thinking={"type": "disabled"}` with a 400. Effort is the control for thinking depth on these models. It defaults to `medium` on all three, so `low` is the step down for your tagging job, while `output_config={"effort": "high"}` is a step up for harder work. The `thinking` parameter can be omitted. In the Python SDK:

```python
response = client.messages.create(
    model="claude-opus-5-6",
    max_tokens=16000,
    output_config={"effort": "low"},
    messages=[{"role": "user", "content": "Tag this ticket: my invoice is wrong."}],
)
```